Two timing cases can hold up the MCP servers an organization provides to Claude Code users with `managedMcpServers` (v2.1.259 or later) over server-managed settings. One is the wait for the server to confirm cached settings. The other is a machine's first launch, when nothing is cached and a non-interactive run may end without the servers. Both disappear when the policy is already loaded at session start, which is what happens with gateway sign-in.